`tool_info` is an object on every `tool_use` block in an Inference hooks tool call frame, the request that lists Claude's tool calls for a Claude Enterprise organization's AI security server. It states who runs or provides the tool. It says nothing about what the tool can reach. Only `type` is guaranteed. Fields that are unknown or don't apply are omitted and never set to `null`, so the whole object can be this small:

```json
{"type": "client"}
```